**"Basic workflows" in the Claude Cookbook: the routing example**

"Basic workflows" is a Claude Cookbook recipe that Anthropic published on December 19, 2024. One of its three multi-LLM patterns is routing, which dynamically selects a specialized LLM path based on characteristics of the input. The recipe illustrates routing in Python with customer support tickets. A first model call analyzes what the ticket says and picks a team, and a second call answers the ticket with that team's prompt. Anthropic describes the code as a sample implementation meant to demonstrate the core concept, not as production code.